Imagine a retailer that wants its shopping agent to run on Amazon Bedrock. In Claude for commerce, the open-source blueprint for commerce agents on Claude, that retailer can pick the Messages API runtime or the Claude Agent SDK runtime. The same pair serves a team on Microsoft Foundry, a team on Claude Models on Google Cloud (Google managed), and a team that routes calls through its own gateway. Neither runtime requires one of those platforms, since both also work against the Claude API.